**Simplest possible Claude call in C#?**

With the Anthropic C# SDK, build a `MessageCreateParams` and await `client.Messages.Create`. The request types for this non-beta path come from `Anthropic.Models.Messages`:

```csharp
using Anthropic;
using Anthropic.Models.Messages;

AnthropicClient client = new();

var response = await client.Messages.Create(new MessageCreateParams
{
    Model = "claude-opus-5-6",
    MaxTokens = 16000,
    Messages = [new UserMessageParam { Content = "What is the capital of France?" }]
});
```

This request sets three properties. `Model` picks Claude Opus 5.6, `MaxTokens` is set to 16000, and `Messages` holds a single user turn expressed as a `UserMessageParam`. The reply arrives in `response.Content` as a list of content blocks, from which you pull the text blocks.